A smart-thermostat maker has firmware in one GitHub project and its companion mobile app in another. Renaming a temperature field means touching both, and the developer has been running two separate agent sessions and reconciling their results by hand.

One Claude Managed Agents session can hold both codebases. The `resources` array passed to `sessions.create` accepts several `github_repository` entries, one for each repo, and each is cloned into the same container before the agent starts. With the Python SDK:

```python
session = client.beta.sessions.create(
    agent=agent.id,
    environment_id=env_id,
    resources=[
        {
            "type": "github_repository",
            "url": "https://github.com/owner/firmware",
            "authorization_token": os.environ["GITHUB_TOKEN"],
        },
        {
            "type": "github_repository",
            "url": "https://github.com/owner/mobile-app",
            "authorization_token": os.environ["GITHUB_TOKEN"],
        },
    ],
)
```

Without a `mount_path`, each lands at `/workspace/<repo-name>`, here `/workspace/firmware` and `/workspace/mobile-app`. The set of repos is fixed for the session's lifetime, so list all of them at creation.